**Reading a browser action call**

Whether the model made a browser call directly or a server tool made it on the model's behalf is recorded, in the Claude platform's beta Messages API, in an optional field named `caller`. The rest of the call says what to do: `name` gives the action, for example `"switch_tab"`, `input` holds its arguments, `toolset_name` is `"browser"`, and `id` follows the pattern `^[a-zA-Z0-9_-]+$`.

```json
{
  "type": "tool_use",
  "id": "sample-1",
  "input": {"tab_id": "<tab id>"},
  "name": "switch_tab",
  "toolset_name": "browser"
}
```

With placeholder identifiers, this shows a tool use block, marked by `type: "tool_use"`.